The head of IT at a retail chain asks Ibrahim whether per-project Claude activity can be pulled into the company's reporting system, since managers currently collect it by asking team leads. He wants one quick terminal test before building anything.

The Claude API's Get Project Usage endpoint returns activity metrics for each project in the new projects experience. A minimal call sends the API key as a Bearer token in the `Authorization` header:

```bash
curl https://api.anthropic.com/v1/organizations/analytics/projects \
    -H 'anthropic-version: 2026-10-21' \
    -H "Authorization: Bearer $ANTHROPIC_API_KEY"
```

Two conditions have to be met first: the organization is on a Claude Enterprise plan, and the key in `ANTHROPIC_API_KEY` has the `read:analytics` scope. Classic projects do not appear here and are reported by `/apps/chat/projects` instead.